**"Use thinking with tools": what the Claude cookbook entry covers**

"Use thinking with tools" is a cookbook entry that Anthropic lists among the thinking examples for Claude Platform. It combines adaptive thinking on the Claude API with tool calls, whether there is just one call or several. The combination places a requirement on the application: thinking blocks, which contain Claude's reasoning, have to be passed back correctly. The entry teaches both the pairing of thinking with tools and that handling of the blocks.